**Card spend the P&L has not seen yet**

Card transactions that have not synced to the ledger are absent from the profit and loss statement, which matters when estimating quarterly tax. For Ramp, whose spend by category serves the expense side of the estimate, such amounts are to appear as an explicitly named adjustment. Year-end work gives Ramp a supporting role: the payee list is built from the ledger, and Ramp vendor and bill records only help confirm it. Claude is given both rules by the tax-season-organizer skill in Anthropic's Small Business plugin.